# Troubleshooting Claude's inline visuals

Inline visuals are the diagrams, charts and interactive tools that Claude builds inside its chat responses. Most problems with them are solved by one more message in the conversation.

**No visual appears on a phone.**
The feature is not on mobile yet. Use claude.ai on the web or one of the Claude desktop apps. Your plan is not the cause, since all plans have the feature while it is in beta.

**You are on web or desktop and Claude answered in text only.**
There is no setting you missed. Inline visuals need no special setup, and Claude decides when one would help. To bring one in yourself, send any version of "visualize this," "show me," "draw this," or "can I see that."

**Elements overlap or labels are cut off.**
When a visual renders oddly or comes back cramped, ask Claude to fix the formatting.

**The visual does not move or respond.**
Say "let me adjust this" or "make it interactive." Either phrase is enough to turn a static visual into an interactive one.

**The visual is too simple, incomplete or off.**
Treat the first version as a starting point. Tell Claude what is missing, what is too basic or what is wrong, and it redraws. You can ask it to add a layer to a diagram or to make a practice exercise harder, and the visual can keep evolving as the conversation does.

**You want the interactive version again on another day.**
Ask Claude to turn the visual into an artifact. The same request is the way to share it with someone else.